`server:skill` is the name format that Claude Code uses in its `/` menu for skills that come from MCP (Model Context Protocol) servers. Claude Code 2.1.332, released November 25, 2026, added skills from MCP servers as a beta feature. Only skills supplied by an MCP server took the `server:skill` form, and all other skills kept their names.